`entryId` and `apiKey` are the two values used to build a Zoom Contact Center channel item, according to the `build-zoom-contact-center-app` skill in the partner-built Zoom plugin. The skill assigns `entryId` to the chat, video and ZVA channels. It assigns `apiKey` to scheduled callback and campaign flows. Building the channel item is the second step of the skill's common lifecycle pattern, after initializing platform context.